# Worked example: one managed MCP policy for Claude Code and Claude Desktop

An administrator on a Team plan wants to allow an MCP server named `tickets`, block one named `filesystem`, apply both rules broadly in the desktop app, and keep skills from MCP servers off. The managed settings file reads:

```json
{
  "allowedMcpServers": [{ "serverName": "tickets" }],
  "deniedMcpServers": [{ "serverName": "filesystem" }],
  "desktopMcpServersListScope": "all",
  "disableDirectMcpSkills": true
}
```

**The denylist.** Each object in `deniedMcpServers` takes exactly one key, which is `serverName`, `serverCommand` or `serverUrl`. Omitting the setting or passing an empty array would block nothing. The key is also valid in user, project and local files, and for servers that users add, all entries merge into one denylist. It is placed in managed settings here so that users can't remove it.

**A conflict.** Suppose a developer adds `{ "serverName": "filesystem" }` to `allowedMcpServers` in `~/.claude/settings.json`. The server stays blocked, because a denied server remains denied even when it matches an allowlist entry.

**The desktop app.** In Claude Desktop v6.28899.2 or later, `"all"` checks the servers that users add against both lists in local Code tab sessions. It also checks servers from `claude_desktop_config.json` in Chat and Cowork, though desktop extensions are not checked there. SSH sessions are covered in Claude Desktop v7.37095.0 or later.

**The skills key.** MCP skills turn on by default for Team and Enterprise plans on January 21, 2027. Deploying `true` before that date keeps them off for servers other than claude.ai connectors.